**Q: If I run the Claude Code Action with a token from a GitHub App that I created myself, that token can only do what I allowed on the app, right? It doesn't pick up anything extra?**

Right. The setup guide for anthropics/claude-code-action puts it this way: "Your app's token will have the exact permissions you configured, nothing more". Whatever you set on the custom GitHub App is the full extent of the token's access.

The same rule means that a permission you leave off the app is missing from the token. The guide requires the custom app to have read/write permissions for Issues, Pull Requests and Contents, so grant those three when you configure it.